One hour into a long run, a tool that writes alt text for a fashion catalog stops authenticating with Claude. The developer expected its temporary token to last half a day, but the AWS credentials used to create it had only an hour of life left.

Short-term API keys on Claude Platform on AWS default to 12 hours, and the real lifetime is the lesser of three values: the requested duration, the expiry of the AWS credentials, and 12 hours. Here the credentials' expiry was the smallest. The SDK does not refresh these keys automatically, so recovery takes a fresh token and a new client. In Python, with the beta `AnthropicAWS` client:

```python
from token_generator_for_aws_external_anthropic import TokenGenerator
from anthropic import AnthropicAWS

def new_client():
    token = TokenGenerator(region="us-west-2").get_token()
    return AnthropicAWS(api_key=token, aws_region="us-west-2")
```

Requesting a longer duration does not lift either of the other two limits.